One parsing function can handle failure details for dynamic workflow runs in Claude Managed Agents (beta), because the `type` and `message` fields found in `result.error` at a run's end also appear in the `error` object of a separate event. That event covers two situations, a run's error and a start refused by the server. A handler that looks up the run by `workflow_run_id` has to check for `null` first, since no run may exist. The event in question is `workflow_run.error`.